**Long-running tasks at the moment the setting changes**

At a market research agency, analysts leave tasks running for long stretches. The operations manager disables Claude's note-keeping at noon and asks whether work that is already running obeys the change.

The answer depends on the version of Claude Desktop on third-party (3P). Memory, the notes Claude saves about a user, is turned off by the `mcp__memory` entry in `disabledBuiltinTools`.

In Claude Desktop 20.24353.0 or later, the entry counts even in a turn that is under way, once the app applies it. The exception is a command or an upload that Claude had already begun.

On earlier versions, a session that began before the entry was added follows it only the next time that session starts. Versions before 19.9903.0 leave memory on regardless.